# Advice column: "Members want their plugin back today"

**The letter.** *We uploaded a new version of our organization-owned plugin through the Claude Platform Plugins API. It sits in a `manual` marketplace. Members no longer have it, and the content scan has read `processing` for half an hour. A colleague thinks scanning might be off anyway. What now?*

**The reply.** Start with your colleague's theory. No field of the Plugins API tells you whether content scanning is on, so "might be off" is not enough to ignore the scan. Even when it is known to be off, the relief is conditional: a scan then normally blocks nothing and you can go on with the version, but the stored result counts from the moment someone switches scanning on.

Next, the members. Because the plugin is organization-owned and in a `manual` marketplace, you can restore it before solving anything else. The served version is the one members get, and you choose it with `served_version_id`:

1. Set `served_version_id` to an earlier version whose scan does not withhold the plugin.
2. When your fixed version's scan reads `pass` or `warn`, set `served_version_id` to that version.

Know the price before step 1: it pins the plugin permanently. Your fix will be served only when someone chooses it, so step 2 cannot be skipped.

Finally, the stalled scan. Resist uploading the same files again. Pick a time limit of your own, 15 minutes for example, and read the scan again later. Should a later read show something other than `processing`, act on that new result. If you reach your limit several times and the scan is still `processing`, contact support.